Tracing a failed request through a Claude Enterprise MCP tunnel starts with 15 minutes of history from two logs, the proxy's and the tunnel client's. Docker Compose prints them by service name:

```bash
docker compose logs --since 15m mcp-proxy
docker compose logs --since 15m tunnel-client
```

Helm installs pick the container in the gateway pods with `-c`:

```bash
kubectl -n mcp-tunnel logs -l app.kubernetes.io/component=gateway -c mcp-proxy --prefix --tail=-1 --since=15m
kubectl -n mcp-tunnel logs -l app.kubernetes.io/component=gateway -c tunnel-client --prefix --tail=-1 --since=15m
```

In either deployment, the names to remember are `mcp-proxy` and `tunnel-client`.